A secondhand bookshop lets customers ask a chat assistant whether a title is on the shelves. The assistant is written in Go, and its author built a small state machine that tracks when Claude wants a stock lookup, runs it and sends the conversation back. Each new tool makes the machine harder to follow.

The Anthropic Go SDK already has this loop. `BetaToolRunner`, a beta feature, handles the tool use conversation automatically and is recommended over a manual loop. The tools it runs are built with the `toolrunner` package, imported beside the main package:

```go
import (
    "github.com/anthropics/anthropic-sdk-go/v2"
    "github.com/anthropics/anthropic-sdk-go/v2/toolrunner"
)
```

A manual loop still fits when a person must approve a tool call first, or when the code needs custom logging or conditional execution. A read-only stock check needs none of those, so the state machine can go.